Catching mistakes before they compound, self-correcting after drift and improving with each iteration are the three benefits Anthropic attributes to agents that can check and improve their own output. It calls such agents "fundamentally more reliable." For this reason verification follows gathering context and taking action as the closing step of the agent loop in the Claude Agent SDK, as Anthropic described it in September 2025.